`BetaAdvisorTool20260301Param` declares the advisor tool, an Anthropic-defined tool for the Claude API, in the Anthropic Go SDK. The struct lives in the beta namespace, as its `Beta` prefix indicates, and requests that include it are made with `client.Beta.Messages.New`. Its name follows the SDK's usual pattern for these tools: a version suffix, here `20260301`, followed by `Param`.